Omar runs a travel agency, and his developer is automating a booking site whose results page is slow to fill in. They want to know how the browser session can simply pause, and how long a single pause may last.

In the browser toolset of the Claude beta Messages API, the `wait` action pauses for a given duration. Its input, `BetaBrowserWaitInput`, has a `duration` number measured in seconds, with a minimum of 0 and a maximum of 30. It also accepts an optional `tab_id`, which defaults to the active tab when omitted.

```json
{"duration": 10}
```

That input pauses for ten seconds. The unit is seconds, not milliseconds, and a value such as 45 falls outside the allowed range, since one `wait` call can last half a minute at most.